Picture a scale for building with Claude whose left end is the greatest developer control and whose right end is the greatest amount of implementation offloaded to Anthropic. The option at the left end, where you write the agent loop and run your own tools and infrastructure, is the Messages API. At the right end, where Anthropic does the hosting, stands Claude Managed Agents. The middle spot, where the loop and tool execution are provided but the process is yours to operate, belongs to the Claude Agent SDK.